**`reason: "refresh_token_reused"` on a revoked OAuth connection**

`refresh_token_reused` is a `reason` value of the `platform_oauth_connection_revoked` activity, which the Claude API returns from `GET /v1/compliance/activities`. It means that a refresh token issued through the OAuth connection (the consent given to an OAuth app) was presented after it had already been replaced or revoked. No person acted in this case, so the record's `actor` is a system actor.